The proposal-builder skill in Anthropic's small-business plugin names six things Claude must never invent, each with a reason. A labor rate is the owner's core economics. A material cost moves constantly and varies by supplier. A lead time is a promise to the customer. A quantity from a photo is excluded because estimated square footage is the classic way a job goes underwater. A subcontractor's price is not the owner's number to give. A discount is always the owner's call.